# Side by side: session status and thread status

Claude Managed Agents (beta) reports lifecycle at two levels. A session is the whole resource, and a thread is a line of execution within it. Every session has a primary thread, and multiagent sessions add child threads.

| State | Session event | Thread event |
| --- | --- | --- |
| Active | `session.status_running`: the agent is processing | `session.thread_status_running`: the thread began executing |
| Waiting | `session.status_idle`: task finished, input awaited | `session.thread_status_idle`: turn finished, input awaited |
| Retrying | `session.status_rescheduled` | `session.thread_status_rescheduled` |
| Over | `session.status_terminated` | `session.thread_status_terminated` |

Both idle events include a `stop_reason`. Both rescheduled events mean that a transient error occurred and an automatic retry is under way. Errors during processing have their own event, `session.error`, whose typed `error` object contains a `retry_status`.

The levels differ most in how they end. A session terminates through an unrecoverable error or by being archived. A thread can end for those same reasons, after which it accepts no further input. An advisor thread also terminates when its consultation ends, and a workflow run's threads are archived by the server itself.

Thread events are not limited to multiagent use, because every session emits `session.thread_status_running` for its primary thread. In multiagent sessions, child-thread transitions are cross-posted to the primary stream as well, so a thread status event seen there may concern a child.

New multiagent threads are announced by `session.thread_created`. Its `workflow_run_id` is the run's ID when the thread belongs to a workflow run and `null` for any other thread. The empty value is `None` in Python, `nil` in Ruby, `Optional.empty()` in Java, and `""` in Go.